"Read-only," applied to a Claude Tag Bundle credential, describes the reach of the Claude Tag API (beta, Claude Enterprise organizations only). It means that the API can read the credential but can't update or delete it. The term doesn't describe what Claude can do, so it shouldn't be taken as a sign that Claude is limited to reading data when it uses that credential.